**Promoting a throwaway metric to an official one**

*Quick one. Ad hoc script measuring citation count flips my pick from v2 to v3 in a Claude eval hill-climb. Steps?*

Stop and fold the metric in before recommending anything, since a number that lives only in a scratch script must not decide the winner.

1. Add it to the runner's grader so that every row carries it.
2. Declare it in `_state.json` under `metrics`.
3. Re-grade the existing variants in place.
4. Rebuild the report and the status table.

Make the recommendation only after those steps. The trigger is that the metric changes which variant you would pick. Once it does, it has to be on the rows, in the status table and in the report, where someone else can verify it.